# Worked Example: Reading a Design System Audit

Suppose a team runs `/design-system audit`, the full audit mode of the design-system skill in the Design plugin from Anthropic's knowledge-work-plugins repository. If a design tool connector is available, the skill tells Claude to audit the components directly in Figma, checking naming, variants and token usage. With a knowledge base connected, Claude is told to search for existing component documentation and usage guidelines.

The report template has five parts, in this order.

1. **Summary.** One line gives the components reviewed, the issues found and a score out of 100.
2. **Naming Consistency.** Each row lists an issue, the components affected and the standard to adopt.
3. **Token Coverage.** Design tokens are the atomic values behind the visual language, and the skill recognizes six categories: colors (brand, semantic, neutral), typography (scale, weights, line heights), spacing (scale, component padding), borders (radius, width), shadows (elevation levels) and motion (durations, easings). The template's table has rows for three of them and sets the number of defined tokens beside the hardcoded values found. It counts hardcoded hex for colors, arbitrary values for spacing, and custom fonts or sizes for typography.
4. **Component Completeness.** Every component is marked on states, variants and docs, then scored out of 10. The template's sample rows read:

```markdown
| Component | States | Variants | Docs | Score |
|---|---|---|---|---|
| Button | ✅ | ✅ | ⚠️ | 8/10 |
| Input | ✅ | ⚠️ | ❌ | 5/10 |
```

   In this sample, Button passes on states and variants with a warning on docs. Input passes on states, has a warning on variants and fails on docs.
5. **Priority Actions.** Three items end the report, led by the most impactful improvement.